**MCP elicitation in a cloud session with no card**

An MCP elicitation request is a server's mid-task request for input, such as a value or a sign-in. In a Claude Code cloud session, the user answers it on a card at claude.ai/code or in the Desktop app's **Code** tab. If no card appears on those surfaces, the request can't be answered there. To end the turn in their own session, the user clicks the stop button.